**Our support bot feels sluggish on the opening message after every deploy, then speeds up. Is there a standard fix on the Claude API?**

If that opening request is a cache miss on your system prompt, pre-warm the prompt cache. Pre-warming means sending a Messages API request with `max_tokens: 0`: the API reads the prompt, writes the cache at your `cache_control` breakpoint, and returns with no output. The usual arrangement is to fire that request at application startup, or on a scheduled interval. Order matters, so let the pre-warm complete before you send real user requests. The prefix they share, typically the system prompt or tool definitions, is then already cached. The pre-warm is charged as a cache write if the prefix wasn't cached yet, and the cache lifetime (5 minutes by default) still applies.